**Where a risk assessment's header and filing place come from**

A feature risk assessment needs the right work-product header at the top and a known place to be stored. Both are read from one configuration file, `~/.claude/plugins/config/claude-for-legal/product-legal/CLAUDE.md`. The storage location is whatever Launch review process names for review docs. The header sits under `## Outputs` and varies with the user's role, for which `## Who's using this` is the reference. Claude gets these instructions from feature-risk-assessment, a skill in the product-legal plugin of Anthropic's claude-for-legal repository.